Two language-tutoring apps move to Claude Haiku 5.5 in the same week. One sees no difference. The other, which tidies up old lesson turns before each call, starts losing the model's earlier reasoning.

The difference comes from preserved thinking, a check that applies on Claude Haiku 5.5 among other models. Each `thinking` block has a `signature` recording the conversation it came from: the top-level `system` prompt, the set of `tools`, and all preceding messages. When the transcript is sent back, the Claude API recomputes that record from what it received and requires a match.

The first app changes nothing it has already sent, even indirectly, so it never notices the check. The second app's tidying produces a record that no longer matches. Its fix is to resend earlier turns unchanged and only append new ones.